**How long will a Claude request wait if I configure nothing?**

*Quick one for the Anthropic TypeScript SDK: default time limit, how to change it, any side effects?*

Ten minutes is the default. Change it with `timeout`, given in milliseconds, on the client or on one request:

```typescript
const client = new Anthropic({ timeout: 60 * 1000 });

await client.messages.create(
  {
    max_tokens: 1024,
    messages: [{ role: "user", content: "Hello, Claude" }],
    model: "claude-opus-5-6"
  },
  { timeout: 120 * 1000 }
);
```

Two things to know. The limit applies to each attempt, and a timed-out attempt is retried, so the whole call can outlast the number you set. Setting `timeout` also switches off the SDK's check for long requests, which otherwise refuses a non-streaming request whose `max_tokens` implies more than 10 minutes.